A legal team that wants an alert report on contracts nearing renewal, or nearing the date by which they must be cancelled, has a starting point in Anthropic's anthropics/claude-for-legal repository on GitHub. The agent there goes through the contract repository, checks it against the team's own playbook, and flags three things: upcoming deadlines, deviations from the playbook, and escalation triggers. This Claude Managed Agent template is called Renewal Watcher, with the slug `renewal-watcher`.